Reading an alert's text first and only afterward fetching live metrics, or the reverse, is not the intended order of work in a Slack incident investigation by @Claude. Alert text, pastes and bot posts count as one data signal, access through reachable connectors counts as another, and both matter. Under the claude-tag-oncall plugin from the anthropics/claude-tag-plugins repository, Claude is directed to read the material it already holds while pulling live data through its connectors, "not one only after the other."